**What wraps the rule when creating a TRES rollup**

Creating a rollup rule in TRES Finance takes more than the filter definition. The request must give the rule a `name`, an `interval` (DAY or MONTH) and the `rule` object itself. Dates are optional: `startDate` and `endDate` bound the rule, and omitting them leaves it open-ended. An optional `ruleId` turns the request into an edit of a pending rule. For attribution in the audit trail, the tres-rollup-rules skill in the Claude Code plugin always adds:

```json
"createdBy": "AI"
```

Together these are the top-level fields of a `RollupRuleCreationRequest`.